Delta flagging in the per-round table of a `/claude-api hillclimb` report follows one rule: a flag goes only on a delta that clears noise. The table lists each round of changes to a Claude-powered app with its train score, test score and guardrail columns. Deltas that stay within noise are suppressed or greyed out, which sends the user's eye to the numbers that actually moved.